Last week Jamal, a touring sound engineer, switched off memory in Claude, and his usage summaries vanished from view. He took that to mean they had been erased.

They are hidden, not erased. The summaries are Claude's monthly recaps, a feature of Free, Pro, Max and Ultra plans that appears only when memory is on. Turning memory off hides stored recaps and leaves them stored.

To remove them, Jamal opens the Reflect page, selects "Delete stored reflections" at the very bottom, then selects "Delete." He doesn't have to turn memory back on first, because this control works with memory on or off. It removes the stored recaps of the account he is using, for all periods and devices, and can't be undone. In some cases, a recap can stay stored for longer.